A day has gone by, and an admin who plans to use a customer-managed key with Enterprise Frontier Safeguards (EFS) still can't find the needed option in the Claude Console. At that point the account team or support is the one to ask, and both key registration and workspace creation stay on hold. Companies going without a key, which is allowed, have no such wait. The item being awaited is **Encryption keys**, on the Data retention page with **Organization** selected.